A developer at a real estate listings service writes a script to pull records of Anthropic staff viewing the company's Claude content. He reuses an administrative key created last year. The audit interface was turned on only this morning, and his script can't read the feed.

The records are Access Transparency events, which are read from the Compliance API Activity Feed. Two kinds of credential work for this: a Compliance Access Key or an Admin API key. Order matters for the Admin API key, because one created before the Compliance API was turned on can't read the feed.

His year-old key predates the switch, which explains the failure. He has two ways forward. He can create a new Admin API key now that the Compliance API is on, or he can read the Activity Feed with a Compliance Access Key.